Picture a bug fix carried out with the built-in toolset of Claude Managed Agents (beta). Finding files by glob pattern is the job of `glob`, and searching text by regex belongs to `grep`. Opening a file on the sandbox filesystem calls for `read`, replacing a string in it calls for `edit`, and saving a file calls for `write`. Running commands in a shell session uses `bash`. Looking up information on the web uses `web_search`, and pulling content from a known URL uses `web_fetch`. Amazon Bedrock does not provide those two web tools.